A podcast network's housekeeping tool requeues every 503 for the next hour. One outdated show-notes upload has cycled through the queue all week with this message:

```text
Anthropic cannot establish where an organization's data is stored, so nothing was deleted.
```

Requeueing will not help. The Compliance API returns this 503 with the error code `organization_data_location_unknown` in `error.details.error_code`. It can come from `DELETE /v1/compliance/apps/projects/{project_id}` on a project in the new projects experience, or from `DELETE /v1/compliance/apps/chats/files/{claude_file_id}` on one of that project's files. Its `x-should-retry` response header is always `false`, which means that a retry returns the same response.

The tool should take the item out of the retry queue and check whether an earlier call already deleted the project. If the content still needs deleting, the next step is to contact the Anthropic representative and include the `request-id` response header.